**Not every idle ends the loop**

Breaking out on the first idle event is too eager, and never breaking out leaves a client reading after the work has stopped. A Claude Managed Agents client tells the cases apart by the kind of idle: it continues when the session is idle at `requires_action` and exits on any other. Sessions created with `async_tools={"type": "enabled"}` follow that rule exactly as sessions without the setting do. The rule is known as the idle-break gate.